**Configuration flags in MCP**

Configuration flags in the Model Context Protocol (MCP) have an effect on functionality. Two areas are particularly affected: server-initiated requests, which go from the server to the client, and streaming capabilities. Recognizing these effects is a learning objective of the Claude Academy course "Model Context Protocol: Advanced topics".